**While a plugin update coming from Git is still being scanned, is the person who owns the plugin left with nothing to use?**

A change on January 7, 2027 addressed that moment. Git-synced updates to member-owned plugins became able to wait for their content scan, and during the wait the member kept the plugin version that they already had.

For example, a member has a working version of their plugin and a newer one arrives through the Git sync. The update can hold until its content scan is done, while the member carries on with the existing version. The change was specific to plugins owned by members and to updates synced from Git.